`src/internal/secure-fs/node.ts` is the module through which code in the anthropic-sdk-typescript repository reaches the file system, in place of `fs`. eslint enforces this. The rule in `eslint.config.mjs` lists the files that still use `fs`, and a file comes off the list when it moves over. Its counterpart, `src/internal/secure-process/node.ts`, is used to start and signal processes instead of `child_process` or `process.kill`. The repository's `CLAUDE.md` also warns that a `*Sync` call blocks the caller's event loop.